`IMeetingAICompanionController` is the Zoom Windows Meeting SDK controller for AI Companion features, fetched from the meeting service (`IMeetingService`):

```cpp
IMeetingAICompanionController* aiCtrl = meetingService->GetMeetingAICompanionController();
```

The Zoom plugin in Anthropic's knowledge-work-plugins repository lists this getter in its controller list for SDK v6.7.2. That list also contains `GetMeetingSmartSummaryController()`, the getter for smart summary, and marks it as deprecated.